**The Allow members to export their own data toggle**

**Allow members to export their own data** is the claude.ai toggle that enables member data export on a Team or Enterprise workspace, which members need before importing workspace history into Claude Desktop on third-party (3P). Only workspace owners see it, under **Organization settings > Data and privacy** on claude.ai. An owner whose page doesn't show the toggle can't turn on member data export themselves and should contact Anthropic support. In a HIPAA-ready organization, member data export can't be turned on.